"Most signal per token" is the rule for picking among evals, or slices (subsets) of an eval, when hill-climbing a Claude-powered app through repeated edits and eval runs. Three properties decide it. First, the mechanism being tuned has to actually drive the score. Second, run-to-run variance should be low even at small rep counts, where a rep is one repeat of the eval. Third, the mechanism should be inspectable, so that the reason a variant won is visible.